# Decision guide: can this Claude API key be turned back on, and where?

When a Claude API key is no longer active, its state and its kind decide whether it can come back. The relevant Claude API call is Enable API Key, `POST /v1/organizations/api_keys/{api_key_id}/enable`, whose job is to take a disabled key and make its `status` `active` again.

| The key is | Can it be turned back on? | Where |
|---|---|---|
| Disabled, and not an Admin API key | Yes | Enable API Key endpoint |
| A disabled Admin API key | Yes | Only in the Console |
| Archived | No | Not applicable |
| Expired | No | Not applicable |

**Is the key archived or expired?** Ask this first. Enable API Key reverses the disabled state only, so neither an archived key nor an expired one can be revived by calling it.

**Is it an Admin API key?** A disabled Admin API key is recoverable, but the API route doesn't do it. Someone has to turn it back on in the Console.

**Is there room for another active key in the workspace?** A disabled key that passes both checks can still be refused. When the workspace has reached its limit of active API keys, Enable API Key answers with HTTP status 400, and the response body holds `workspace_api_key_limit_exceeded` in `error.details.error_code`. That error concerns the number of active keys in the workspace, which is a separate question from whether the key was archived, expired or disabled.